# Worked example: charting a nuisance count and its defenses

Suppose a landowner sues a neighboring business for private nuisance, and the business pleads statute of limitations, laches, release, failure to mitigate and assumption of risk. The claim-chart skill in Anthropic's claude-for-legal repository (litigation-legal plugin) has a baseline element template for each.

The count comes first. Drawing on Restatement (Second) of Torts § 821D, the template asks for the landowner's interest in the use and enjoyment of land, substantial and unreasonable interference with it, causation by the business's intentional or negligent conduct, and damages.

The defenses are mapped in the same manner, with elements, evidence and a gap list. The business raises them, so it generally must prove their elements.

- **Statute of limitations:** The chart needs the applicable period, the specific accrual date with any discovery-rule or tolling analysis, and a complaint filed after the period ran.
- **Laches:** This equitable defense needs the landowner's unreasonable delay in asserting the claim and prejudice to the business caused by that delay.
- **Release:** The business points to a valid release agreement that covers these claims, is supported by consideration (generally required), and was executed by a party with authority.
- **Failure to mitigate:** The landowner could have reduced damages by reasonable effort and failed to make it, and the business identifies the amount of the possible reduction.
- **Assumption of risk:** The landowner actually knew of the risk and accepted it voluntarily, and the injury resulted from that risk.

If the file held a signed release but nothing on the signer's authority, the fourth release element would go on the gap list. Before mapping, the user confirms whether the jurisdiction's pattern instruction adds, drops or rewords any element.